**Q: I tend to open chats with "Hi, Claude" before getting to the point. My guess is that Claude Enterprise's Auto option holds off on choosing a model until I ask for something real. Is that right?**

Yes. Auto, the model router Anthropic released in beta for Claude Enterprise on December 14, 2026, picks a model once there is a specific task, such as drafting a document or analyzing data. A chat that opens with a greeting like "Hi, Claude" or with a general question usually starts on Claude Sonnet 5.5 until there is a task to match. The router's choice at that point is among Claude Haiku 5.5, Sonnet 5.5 and Opus 5.5.